**Compaction summaries on Claude Opus 5.6**

Compaction is a beta feature for which the model writes a summary. Claude Opus 5.6 writes longer compaction summaries than Claude Opus 5.5. With a low `max_tokens` (`maxTokens` in Java and PHP, `MaxTokens` in C# and Go), a summary can be cut off or missing. This can happen even when the API returns no error, so leave room for the summary in requests to Claude Opus 5.6.